Two hosts can serve one MCP tunnel in Claude Enterprise while relying on a single certificate authority (CA). When an engineer builds the list of expected CA fingerprints for an Owner to compare with **Certificates**, the first host's CA covers both machines in that arrangement. The second machine is what Claude Enterprise calls an added host, and the CA that it uses is the one belonging to its first host.